Thinking is a prompting topic that takes a different form in each Anthropic model guide that lists it:

- **Claude Fable 5.1 and Claude Mythos 5.1:** passing thinking blocks back unchanged.
- **Claude Sonnet 5.6:** reducing thinking.
- **Claude Sonnet 5.5:** running without up-front thinking.
- **Claude Opus 5.5:** prompts written for thinking disabled.
- **Claude Sonnet 5 and Claude Opus 4.8:** effort and thinking-depth calibration.

Read the guide for the model you are using before turning to the general techniques.